**A colleague told me the AccuWeather widgets in Claude show 24 hours of hourly forecast and two weeks of daily. Can you confirm, and what other widgets are there?**

Your colleague's figures are too high. In the Claude marketplace listing for the AccuWeather® plugin, the Hourly Forecast widget covers 12 hours and the Daily Forecast widget covers 10 days. The listing gives eight widget features in all. Besides those two forecasts, they are Current Conditions, MinuteCast™, Today/Tonight, Historical Weather, Interactive Radar Map and Government Alerts. The set therefore spans present conditions, several forecast ranges, past weather, a radar map that can be interacted with, and alerts from government. The numbers to remember for the AccuWeather® plugin are 12 hours for hourly and 10 days for daily.